**Whose facts are filed under which key on a marketplace**

A marketplace brings together shoppers and the operators who run businesses on it, and the anthropics/commerce-agents reference agents key remembered facts differently for the two. Facts about a shopper go under the shopper. On the merchant side, Anthropic's reference merchant agent uses the `merchant_id` of the operator's own business as the key, which makes that business the merchant agent's memory subject.